At an auto repair shop, a mechanic has a complaint about scheduling but keeps quiet when the owner asks how things are going. The owner senses she is hearing only polite answers and wonders how to get honest ones.

Anthropic's case study on Pacific Community Ventures (PCV), a community lender that backs small business owners, names this gap directly: workers tell an anonymous survey things they would never say to their boss. PCV collects those answers with AIKKA, its voice survey tool, where people who opt in speak for up to five minutes at a time in their native language. Claude tags the transcribed responses for sentiment, emotion and theme. PCV strips out the names and then passes the responses back to the small business owners as feedback they can act on.